**Q: Can a listener in the Email Agent Demo fire on anything besides incoming mail? I'd like something that runs on a clock.**

It can. Listeners in Anthropic's Email Agent Demo, the TypeScript files that react to email events, have six event types to choose from:

```typescript
"email_received"  // Most common - new email arrives
"email_sent"      // User sends an email
"email_starred"   // Email is starred
"email_archived"  // Email is archived
"email_labeled"   // Label added to email
"scheduled_time"  // Time-based (cron) - requires scheduler setup
```

For something that runs on a clock, `scheduled_time` is the one to use. It is time-based (cron) and, unlike the other five, is marked as requiring scheduler setup. The chosen type goes in the `event` field of the listener's exported `config` object.